# Design note: automation for a Claude Enterprise organization

## Context

Our company uses Claude Enterprise, the kind of Claude organization meant for Claude apps such as claude.ai. Administrators currently work in Organization settings in claude.ai and view usage in its Analytics dashboard. This note proposes moving three tasks into code.

## Credential

Programs manage a Claude organization with Admin API keys and tokens, which exist for both Claude Console and Claude Enterprise organizations. For ours, an Enterprise Admin API key manages the organization through the APIs its scopes cover. The key's scopes therefore need to cover each API chosen below.

## Task 1: members and groups

User management in Claude Enterprise means managing members and groups, and from code it is done with the Admin API. A group connects members to custom roles. Groups belong to the parent organization, which holds a company's linked organizations.

## Task 2: an adoption report

Leadership wants to see how staff use Claude. The Analytics APIs fit, as they report either how people use Claude in Claude Enterprise or Claude Code use. The first of those subjects is the one this report needs.

## Task 3: the existing annual audit

The auditors already review activity records each year. The Compliance API reads those records from code. For a Claude Enterprise organization it reads chats and files as well. It is one of the features turned on once for the parent organization and applied to every linked organization.

## Summary of choices

| Task | API |
|---|---|
| Members and groups | Admin API |
| How people use Claude | Analytics APIs |
| Activity records | Compliance API |